A tutoring app assembles its own `messages` array and rewrites old turns to keep lessons short. Before moving to Claude Fable 5.2, its developer wants to find every rewrite that would break.

Claude Fable 5.2 gives each Messages API request a prefix check. The check fails, with a 400 error, when `system`, `tools`, or earlier messages change mid-conversation and thinking blocks are then sent back. A test session exposes these edits:

1. Send `thinking-binding-controls-2026-08-01` in the `anthropic-beta` header.
2. Set `thinking.block_binding.prefix_mismatch_behavior` to `"drop_block"`, which drops affected blocks and lets the conversation continue.
3. Log `input_transformations`.
4. Fix every `prefix_binding_mismatch` entry.

The test can run against the current model, Claude Fable 5.1 or Claude Opus 5.5. It matters for code that builds the history itself; nothing changes where Claude Code, claude.ai, Claude Managed Agents, or the Claude Agent SDK manages it.